**Q: When is Claude on Amazon Bedrock the right pick for a developer? And does it reach GovCloud?**

Claude on Amazon Bedrock lets developers build with Claude models through AWS's own service. Anthropic says this option suits customers that want AWS as their data processor, or that want inference (the running of the model) kept in a supported geography.

It does reach AWS GovCloud (US), where it includes select models. The other developer option that Anthropic lists alongside it is Claude Platform on AWS, which gives access to the full Claude Platform and is operated by Anthropic.